Maribel writes the same kind of weekly status summary every Friday and keeps pasting a long block of instructions into each new chat with Claude. She has never written a configuration file and doesn't want to start.

A Claude plugin fits her need. A plugin packages skills, commands, and connectors, and she can make one for her own workflow in claude.ai or the Claude desktop app without writing any files. On the your plugins page (claude.ai/customize/plugins/yours), she selects **Add > Create with Claude**, describes the Friday summary job, and saves the plugin that Claude produces to her account. If **Create with Claude** and **Create a plugin** are both missing from the **Add** menu, plugin creation isn't available on her account.